Once subagents fold into the main agent, much of the code and prompt text that connected them is removed. In the single-agent-loop-kit support-desk example this covers the router's rules on routing order, the brief and summary hops together with the step that builds the final reply from subagent summaries, and the `delegate` tool with its enum of specialists. `run_subagent` and the per-agent loop survive for one case alone, calling diagnostics as a tool. The example's "Single loop plan" of 2026-10-08 calls these pieces glue.